The finance manager at a small software firm pays for API usage in advance and relied on the balance topping itself up. One morning she finds that automatic top-ups are switched off, and nobody remembers touching the setting.

Two activity types in Claude's Compliance API feed cover this setting for an API prepaid organization. `prepaid_auto_recharge_disabled` records that auto-recharge was turned off, and `prepaid_auto_recharge_updated` records that its settings were changed. Both can be requested together:

```
GET /v1/compliance/activities?activity_types[]=prepaid_auto_recharge_disabled&activity_types[]=prepaid_auto_recharge_updated
```

The `actor` field on each activity identifies who acted. A page of results can hold fewer than `limit` activities while `has_more` is `true`, so her engineer should keep paging until `has_more` is `false` before concluding that nothing happened.